# Worked example: a TypeScript Agent SDK program on Claude Platform on AWS

A developer wants a script that asks Claude about a repository and sends its requests through Claude Platform on AWS, the Anthropic-operated Claude API with AWS authentication and billing. The Agent SDK honors the environment variables that the Claude Code CLI uses. Any program that spawns the Claude Code subprocess can therefore select this provider by setting `CLAUDE_CODE_USE_ANTHROPIC_AWS`, `ANTHROPIC_AWS_WORKSPACE_ID` and one form of authentication before the call. That form is either AWS credentials or `ANTHROPIC_AWS_API_KEY`.

```typescript
import { query } from "@anthropic-ai/claude-agent-sdk";

process.env.CLAUDE_CODE_USE_ANTHROPIC_AWS = "1";
process.env.ANTHROPIC_AWS_WORKSPACE_ID = "wrkspc_01ABCDEFGHIJKLMN";
process.env.AWS_REGION = "us-east-1";

for await (const msg of query({ prompt: "What's in this repo?" })) {
  console.log(msg);
}
```

No credential appears in this code. It depends on the ambient AWS credential chain, which supplies the credentials used for SigV4 request signing.

The workspace line has to stay even when the AWS credentials are valid. Those credentials do not imply a workspace, and each request to Claude Platform on AWS must carry the ID. An unset or empty value is the likely cause of a missing-workspace error.

Switching to a workspace API key takes one more assignment before `query`:

```typescript
process.env.ANTHROPIC_AWS_API_KEY = "your-workspace-api-key";
```

Once this variable is set, the key wins over SigV4. The principal using it must also be allowed the `aws-external-anthropic:CallWithBearerToken` action. If the key goes stale, regenerate it in the AWS Console under **Claude Platform on AWS → API keys**. Leaving the variable unset returns authentication to AWS credentials.